Halfway through a background search for an article, a freelance journalist named Oksana sees her research assistant fail and wonders whether to ask again. In the Chat SDK × Claude Managed Agents quickstart, the answer depends on which message appeared.

"I lost my connection mid-research, but the work continues on the server" means the Anthropic event stream dropped in the middle of the turn. She should not resend, because that would queue a duplicate research run. She reopens the chat from the sidebar once the turn finishes.

`Research run stopped early (retries_exhausted)` calls for the opposite move. The model or the sandbox hit repeated errors, commonly model overload, and the `session.error` lines in the server log say which. This failure is transient, so Oksana should send the message again.